Asking an agent to count the files in its working directory, when its Claude Managed Agents (beta) session was created without `initial_events`, means sending a user event. Build a `user.message` whose `content` holds a text block, then deliver it to the session by ID from the Python SDK:

```python
event = {
    "type": "user.message",
    "content": [{"type": "text", "text": "Count the files in the working directory."}],
}
client.beta.sessions.events.send(session.id, events=[event])
```

Expect most session samples to need changes on Amazon Bedrock. The method doing the delivery is `client.beta.sessions.events.send`.